**If two people from the same store use the merchant agent in anthropics/commerce-agents, what does its memory get filed under?**

It gets filed under the merchant. The reference merchant agent in Anthropic's anthropics/commerce-agents repository, which works with an operator inside their back office, keys its memory by `merchant_id`. The function that picks this key is `memory_subject`, and you will find it in `merchant_agent/executor.py` (in the repo, `merchant_agent/` is short for `merchant-agent/core/merchant_agent/`). So the subject of what the agent remembers is the business identified by that `merchant_id`. If you are reviewing how your own build scopes remembered facts, `memory_subject` is the place to compare against.